**`verification_program_role_invite_sent`**

`verification_program_role_invite_sent` is an activity type in the Claude Compliance API feed served by `GET /v1/compliance/activities`. It records that a person was sent an email invitation to hold a role in the organization's verification program. Like other types, it is a valid value for the `activity_types[]` filter, which returns only activities of the listed types.

```
GET /v1/compliance/activities?activity_types[]=verification_program_role_invite_sent
```